**Q: The curl installer for Anthropic's `ant` CLI looks Unix-only. Does that rule out my Windows desktop?**

It doesn't. Windows Subsystem for Linux (WSL) gives you a place to install it. Set up WSL by following https://learn.microsoft.com/windows/wsl/install, open a WSL shell, and run the same curl command that macOS and Linux users run:

```bash
curl -fsSL https://platform.claude.com/install/ant.sh | sh
```

One rule follows from that setup. When you sign in with the CLI inside WSL, for example with `ant auth login --profile admin --admin` to manage a Claude Console organization, run your code inside WSL too. That is how your code finds the sign-in.